Every month, the office manager at a landscaping firm asks Claude for a new seasonal flyer. Each time she pastes in the same block of notes on fonts, colors and tone from a text file on her desktop.

A Skill, a reusable package of expertise that Claude applies to future requests, removes that repetition. The time to build one is after she has refined the materials to her satisfaction. She has a conversation with Claude about creating a skill that captures the firm's specific branding approach, then uploads the style guidelines and reference documents to it. From then on, her design requests apply this expertise automatically, without re-explaining, and the quality stays consistent. Her request for the autumn flyer can focus on what is new that month.